**We haven't received a single organization webhook event from Anthropic in weeks. Can I take silence to mean everything is fine?**

Not safely. With organization webhooks (beta on the Claude API), Anthropic gives no notice when it drops an event, disables an endpoint, or skips an event because the endpoint is disabled. Silence looks the same in all those cases.

The fix is to catch up, meaning you check your keys, buckets, or user profiles directly through the API. Schedule it at a regular interval, such as once a day, and also run it:

- when you first add event types to an endpoint
- after your endpoint has had an outage
- after you turn an endpoint back on